Data written to Claude Platform before a customer's key takes effect remains under Anthropic's key. Short-lived data does too: anything with a TTL below 24 hours, cache being one example, and anything that isn't at rest. The features that store such data stay available. These categories fall outside the coverage of customer-managed encryption keys (CMEK).